**Error handling in the Claude API Go SDK**

Most Claude SDKs map each HTTP status to its own exception class, and code catches those classes in a chain ordered from most specific to most general. The Go SDK works differently. Every non-2xx response from the Claude API comes back as one type, `*anthropic.Error`, whether the status is 404, 429 or anything else. Since the type alone cannot tell failures apart, Go code replaces the catch chain with two steps: unwrap the returned `err` using `errors.As`, then switch on the `StatusCode` field.

```go
_, err := client.Messages.New(ctx, params)
if err != nil {
    var apierr *anthropic.Error
    if errors.As(err, &apierr) {
        switch apierr.StatusCode {
        case 404:
            // bad model ID / resource
        case 429:
            // back off and retry
        default:
            // other API error - apierr.StatusCode, apierr.RequestID
        }
    } else {
        // transport-level error (*url.Error wrapping *net.OpError, etc.)
    }
}
```

The structure has two levels. At the outer level, `errors.As` separates API error responses from everything else. A true result means that the API answered with a non-2xx status, and `apierr` now holds that error. A false result means that the failure is at the transport level; a typical example is a `*url.Error` that wraps a `*net.OpError`.

At the inner level, the `switch` does the work that separate exception classes do in other languages. Each status that the program treats differently gets its own `case`, and the `default` branch collects the remaining API errors.